**A colleague says `auto` is the recommended policy in Claude Managed Agents, so we should put it on every custom tool, including the one that permanently deletes accounts. Right?**

Only partly. `auto` is the recommended `permission_policy` for a new custom tool whose client checks `evaluated_permission` before running a call. Three situations call for `always_ask` instead: a person must approve the call, you can't undo the tool's effects, or relayed end-user text alone should not make the tool run. Permanent deletion falls under the second, so give that tool `"permission_policy": { "type": "always_ask" }`. A new order-status lookup suits `auto`.

The recommendation covers new tools, so an existing tool's policy stays as it is unless you deliberately want it changed. Note also that `auto` can return `ask`, so your client still needs to send `user.tool_confirmation` events.